When an archived Smart Report (an aggregate usage analysis) comes back onto the organization's default report list, or when a report gets a new name, the actor is either an organization admin or the delegate who ran it. A delegate is a member permitted to run reports within a limited scope. The Claude API's `GET /v1/compliance/activities` labels the restoration `claude_insights_report_unarchived` and the name change `claude_insights_report_renamed`.